While debugging, Dina Obi sometimes pastes chunks of configuration into her prompts, and Claude also opens files in her repository that may contain credentials. She would rather those values never reach the model at all. According to SonarSource, its SonarQube plugin for Claude scans for exactly this. Every file Claude reads and every prompt the user enters is automatically checked against 450+ secrets patterns. The timing matters: the scan happens before the content reaches the LLM context window, the text the language model actually sees, and SonarSource says this is meant to keep secrets from leaking to the model. Secrets scanning ships as part of the plugin, so Dina installs it, runs `/sonarqube:integrate`, and the scanning covers both her prompts and the files Claude reads.